**Entra tokens arriving with an `sts.windows.net` issuer**

An access token with `iss` `https://sts.windows.net/TENANT/` and `aud` `api://CLIENT_ID` is in v1 format, which is the default output of a new Microsoft Entra app registration. Such tokens don't match the version 2 issuer and audience that a Claude Desktop bootstrap server (the organization's HTTPS configuration endpoint) is set up to expect. An admin who can't edit the registration has to make the server accept v1 as well as v2. Otherwise the fix is the value `2` in the **Manifest** field named `accessTokenAcceptedVersion` or `api.requestedAccessTokenVersion`.